Get IP Allowlist is a beta Organization endpoint in the Claude API that reports two things about an organization: the IP allowlist itself, and whether that allowlist is enforced. It is a `GET` request on the same path that Replace IP Allowlist uses with `POST`.

```
GET /v1/organizations/ip_allowlist
```